A developer at a board-game publisher built a Monday email that nudges colleagues who "haven't tried Claude yet." It skips anyone whose lookup fails and nudges anyone whose spend is zero. This week it nudged the company's busiest rules editor, and the logs show no failure.

The job reads `period_to_date_spend`, a member's spend so far in the period, from the Spend Limits API (`GET /v1/organizations/spend_limits/effective`, Claude Enterprise organizations only). That reading can be temporarily unavailable, and the field then contains `"0"` rather than raising an error. An active member can therefore show zero, and error handling never fires.

Treat the field as informational, and do not take `"0"` as proof of inactivity. For spend reporting, the cost endpoint of the Usage and Cost Analytics API covers a date range, can group by member, and requires the `read:analytics` scope.